A firm's onboarding specialist is setting up a catering client. She has two questions about working from Claude: whether she can manage rules for the client's incoming bank transactions, and whether transactions can be imported. The Intuit Accountant Suite connector, which brings QuickBooks client books into Claude for accounting and bookkeeping firms, has tools (named operations that Claude can call) for both. Three of them concern bank feed rules: `bank_feed_create_rule`, `bank_feed_list_rules` and `bank_feed_delete_rule`. Two concern transaction imports: `bank_feed_transaction_import_start` and `bank_feed_transaction_import_check`. The rule tools are named for creating, listing and deleting, while the import pair is named for starting an import and checking it. All five share the `bank_feed_` prefix with the connector's other bank feed tools, such as `bank_feed_categorize`.